Between client calls, a lawyer at a large firm wants to think through a general wage question that belongs to no particular client. One client's engagement is still selected, and nothing about it is finished, so closing it would be wrong. The matter-workspace skill in the employment-legal plugin, part of Anthropic's claude-for-legal repository, offers a way to detach:

```
/employment-legal:matter-workspace none
```

The plugin records which matter is current on the `Active matter:` line of the practice-level CLAUDE.md, the file that holds the practice profile. With `none`, Claude is told to set that line to `none — practice-level context only` and to confirm with the user. The lawyer then works at practice level, attached to no matter. Running `/employment-legal:matter-workspace switch <slug>` later makes a matter active again.